**Q: Our launcher file is definitely there and it's executable, I checked twice. So the setting can't be the problem, right? Code sessions in Claude Desktop on 3P still refuse to start.**

The setting can still be the problem. A valid file isn't enough, because the value that names the corporate launcher must also follow Claude Code's launcher value format. If it doesn't, Claude Desktop on 3P can't use the launcher and the Code session doesn't start.

That value lives in Claude Code's managed settings, either as `processWrapper` or as `CLAUDE_CODE_PROCESS_WRAPPER` in the `env` block. Compare what you wrote there with the launcher value format that Claude Code defines. Should the value turn out to be correct, check which Claude Code version the launcher runs and, for SSH sessions, the checks on the host.